**Can my cleanup script close open workflow runs by interrupting after the money runs out?**

*Plan: when a Claude Managed Agents session reaches `budget_reached`, send `user.interrupt` so that the open dynamic workflow runs are finished off. Sound?*

That plan won't work. A `user.interrupt` sent to a session at its budget cap ends no dynamic workflow run, because the budget has already paused the runs. Each paused run has emitted `workflow_run.status_idle` and remains open. With all threads paused at the cap, the interrupt is accepted and ignored, and it is never persisted. Your script should therefore not mark those runs as ended. If someone later raises the budget above the consumed list cost or removes it with `"budget": null`, the paused work resumes and each paused run emits `workflow_run.status_running`.